**Q: Our Entra app already exposes `api://{client-id}`, which I assumed was all any OAuth client needs. Why won't Entra issue a token to our Claude connector?**

That default URI isn't sufficient for Claude. When Claude connects to your MCP server, it sets the OAuth `resource` parameter to the server's full URL, path included, for example `https://your-server.example.com/mcp`. Microsoft Entra ID issues a token when that value appears under **Expose an API > Application ID URI** on the app registration that represents your protected API. In the app's manifest, the same list is called `identifierUris`. Since `api://{client-id}` doesn't match the URL Claude sends, add your MCP server URL there as an additional Application ID URI.